# Troubleshooting: the Claude Desktop PKG "installed", but the Mac still asks for an administrator

**Symptom.** You run Claude Desktop in a third-party (3P) deployment. To stop macOS from asking standard users for an administrator's name and password at update time, you pushed a `.pkg` over an app that came from an earlier `.pkg` or was in `/Applications` from the `.dmg`. The install was reported as successful, yet the prompt still appears.

**First check: was the package older than the installed app?** macOS leaves a newer app unchanged when an older `.pkg` is installed over it, and it still reports that the install succeeded. The success report therefore doesn't show that the app was replaced. The package has to be at least as new as the copy of Claude Desktop already on the Mac.

**Second check: was the package recent enough?** Prompt-free automatic updates for standard accounts come with the `.pkg` of Claude Desktop 7.37095.0 or later.

**Fix.** Hold the next attempt until the version served by the `.pkg` download link, `https://claude.ai/api/desktop/darwin/universal/pkg/latest/redirect`, passes both tests: 7.37095.0 or later, and no older than the app on the Mac. Then deploy it again.

**If both checks pass,** consider the other causes of the prompt. On a Mac used by several people, an update that installs for one standard user makes macOS ask the other standard users before the next one, and an update that installs for an administrator, or an administrator's credentials entered at the prompt, makes it ask all of them. Stopping automatic updates and deploying each version yourself avoids this. With a bootstrap server or the admin console, macOS can ask a user until the app has downloaded that configuration once for them.